**Restricted government data and Anthropic's Claude**

FedRAMP certifies cloud services. Anthropic describes AI models as software components that deploy within authorized environments, so the hosting arrangement matters when an agency places restricted data with Claude. For Controlled Unclassified Information (CUI), Anthropic's position is that most of it can be processed in a FedRAMP High environment. Three paths lead there: Claude for Government, Amazon Bedrock, and Google Cloud Vertex AI.

Claude Enterprise stands on different footing, because it is currently not FedRAMP authorized. What Anthropic offers for it is the "[Anthropic] 2026 NIST 800-171r3 Attestation Letter", a third-party attestation against NIST SP 800-171r3 that customers can obtain under a nondisclosure agreement (NDA). This document does not amount to a government authorization, and it is not a CMMC certification. Each customer determines for itself whether it is suitable.

The same lack of authorization shapes where other sensitive records go. Agencies that handle federal tax information under IRS Publication 1075, criminal justice information (CJIS), or data with similar restrictions typically work in Claude for Government, or with Claude through Amazon Bedrock in AWS GovCloud or Vertex AI with Assured Workloads. Whichever they pick, it sits inside an environment approved by the agency's security team.

Choosing a cloud path also determines who sends the invoice. Bedrock and Vertex AI provide Claude as a managed service, and the cloud provider bills for it, typically per token at its standard Bedrock or Vertex AI pricing. Agencies learn the pricing and commitment requirements from their AWS or Google Cloud account team.